**Q: I'm new to this and writing a parser. What does the response look like when I list project tag keys, and how do I know I've reached the end?**

The List Project Tag Keys response (`GET /v1/organizations/apps/project_tag_keys`, Claude Admin API) has two fields. `data` is an array of `BetaProjectTagKey` objects, the tag keys on the current page, ordered newest first. `next_page` is a string or `null`. When it's a string, it is an opaque cursor, so pass it back unchanged as the `page` query parameter, along with the same `include_archived` value. When it's `null`, there are no more results and you're done. The Admin API for project tags is in beta for eligible Claude Enterprise organizations.